**Practice set: match the request to the Claude Code feature**

**1. "I'm halfway through a refactor on my desktop and want to continue from my phone."**
Remote Control. It connects claude.ai/code or the Claude mobile app to the session on the desktop and is the choice for continuing local work from another device. It requires a Pro, Max, Ultra, Team, or Enterprise plan.

**2. "I want to fix a bug in a repo I never cloned, and try three other tasks alongside it."**
Cloud sessions. They are meant for starting without local setup, for uncloned repositories, and for running multiple tasks in parallel.

**3. "Our team uses cloud sessions, but this one has to run inside our network."**
A self-hosted environment. The organization deploys runners on its own infrastructure, which is an option on Team and Enterprise plans. A developer then starts a cloud session and selects the organization's environment.

**4. "The code sits on a cloud VM that I reach with `ssh`."**
An SSH session. Add an SSH connection in Claude Desktop, start a session from the **Code** tab, and pick the remote machine. Claude executes on the VM. SSH sessions also suit tasks that can keep running once the laptop is closed.

**5. "I want a review to happen every day without starting it myself."**
A scheduled task. The trigger is a schedule, the setup is choosing a frequency, and the task can run on the CLI, on Desktop, or in the cloud.